**Q: Can an agent proxy rule get deleted as a side effect of deleting something else? If so, how do I spot that in the Compliance API?**

Yes, and the `ccr_agent_proxy_rule_deleted` activity from the Claude Compliance API (`GET /v1/compliance/activities`) marks two such cascades. An agent proxy rule belongs to a profile and can add a managed credential to the requests it allows.

`deleted_with_profile` is true when the rule was removed as part of deleting the whole profile, and `profile_id` then names the deleted profile. `cascade_trigger_credential_id` is set when a cascading DeleteAgentProxyCredential removed the rule because the rule referenced the deleted credential through `inject_credential`.

At most one of the two is set on any activity, so a profile-delete cascade never carries `cascade_trigger_credential_id`, and your code can treat the two causes as exclusive branches.